Many developers porting a codebase to a new language have no built-out or ported test suite to compare behavior with. They can still complete that comparison, because the original codebase remains the ground truth whether the tests are inherited or newly made. A team that cannot inherit such a referee can have Claude build one. This is the lesson Anthropic draws from Mike Krieger's Python-to-TypeScript port in its July 2026 code migration guide for Claude Code.